**Self-issued CA certificate for an MCP tunnel: full checklist**

A CA (certificate authority) certificate issued through your own PKI for MCP tunnels on Claude Platform (research preview) has to satisfy every item below:

- One PEM-encoded certificate, up to 8 kB.
- `BasicConstraints` present with `CA:TRUE` and marked critical.
- `SubjectKeyIdentifier` present.
- `keyCertSign` included in `KeyUsage`.
- Currently within its validity period.
- RSA of 2048 bits or more, or ECDSA P-256 or larger, with a signature of SHA-256 or stronger.

The setup component generates a compliant CA automatically.